Every month Callum, a developer volunteering for a food bank, generates a spreadsheet, a slide deck and a PDF in three separate chats, each opened with a vague request and followed by several rounds of corrections. His token use keeps growing. He works with Claude Skills (beta) through the Anthropic Python SDK, and three tips from the Claude Cookbook notebook "Introduction to Claude Skills" (October 2025) apply. First, use the `"latest"` version for Anthropic skills, which is automatically optimized:

```python
container={"skills": [{"type": "anthropic", "skill_id": "pptx", "version": "latest"}]}
```

Second, batch the work by creating multiple files in one conversation when possible. Third, be specific, because clear instructions mean fewer iterations. Callum now writes out the slide titles, the figures and the chart type in his first message, and he asks for the month's documents in a single conversation.